**The revenue opportunity follow-up in Claude persona work**

The revenue opportunity follow-up is a prompt to send Claude after it has analyzed customer research and sorted customers into behavioral segments. It asks Claude to name the segment that would be the biggest revenue opportunity if the product experience were optimized for it, and to explain the specific product changes involved. An example wording: "Which segment represents the biggest revenue opportunity if we optimized the product experience for them? Walk through what we'd need to change."